**I was told my Claude Code logins would show up under Settings > Account, but there's nothing for Claude Code in my list. How am I supposed to log it out?**

Go to Settings > Claude Code. Settings > Account is the first place to look for Claude Code sign-ins made with your Claude account, but when they aren't listed there, you manage your Claude Code authorization tokens in Settings > Claude Code. Click the trash can icon to remove a token, which logs you out of Claude Code. Removing the token leaves you signed in to Claude everywhere else, unlike logging out of all active sessions, which signs out every device.